**Q: Users say things like "30 minutes at 10am Monday", but my function wants start and end timestamps. Must I pre-parse dates and emails before calling Claude?**

Anthropic's tool use tutorial sends the user's sentence unparsed, and Claude turns it into structured input that fits the tool's `input_schema`. The `create_calendar_event` tool requires `title`, `start` and `end`, with `attendees` and `recurrence` optional. Given "Schedule a 30-minute sync with alice@example.com and bob@example.com on Monday, March 30, 2026 at 10am," the expected `input` in the `tool_use` block from `claude-opus-5-6` is:

```python
{'title': 'Sync', 'start': '2026-03-30T10:00:00', 'end': '2026-03-30T10:30:00', 'attendees': ['alice@example.com', 'bob@example.com']}
```

The 30-minute duration became an `end` time, both addresses landed in the `attendees` array, and `recurrence` was left out.